A project manager at a small biotech is assembling documents for the FDA. He has two questions: what electronic form the package must take, and how its contents should be arranged.

The clinical-trial-protocol skill in Anthropic's anthropics/healthcare repository lists one FDA resource for each, under the Submission category of its drug/biologics table. For electronic submission standards it points to the eCTD format, the electronic Common Technical Document:

https://www.fda.gov/drugs/electronic-regulatory-submission-and-review/electronic-common-technical-document-ectd

For guidance on the structure of the CTD it points to CTD Organization:

https://www.fda.gov/media/71666/download

Both entries apply to drug and biologics work. They are part of Step 2.2 of the skill's research reference, which Claude runs only when the intervention type is "drug" or "biologics".